Halfway through building a car rental pricing assistant, a Java developer needs to send one field that the request builder has no method for. The plan on the whiteboard is to abandon the library for that call and assemble the JSON and HTTP request by hand.

That rewrite isn't needed. The Anthropic Java SDK is typed around the documented Claude API, yet it also allows work with undocumented or not yet supported parts of the API. Three methods set request parameters that the SDK has no typed setter for, one for each part of a request:

- `putAdditionalHeader` adds an HTTP header.
- `putAdditionalQueryParam` adds a query parameter to the URL.
- `putAdditionalBodyProperty` adds a property to the request body.

The pricing assistant's missing field belongs in the body, so `putAdditionalBodyProperty` is the method to call, and everything else in the request keeps using the SDK's typed methods.